**Textbook passage: citing documents by reference with the Claude Python SDK**

A request that enables citations does not have to contain the document's bytes. The Claude Messages API offers two kinds of reference: a web address for a PDF, and an identifier for a file uploaded through the Files API.

The first suits a PDF that is already published. The `source` of the `document` block has the type `url` and holds the address, so the application neither encodes nor uploads anything. The second suits a file that has been uploaded beforehand. The upload returns an `id`, and that value becomes the `file_id` in a source of type `file`. Plain text files and PDFs share this `file` shape, so the block does not change with the format.

```python
import anthropic

client = anthropic.Anthropic()

def summarize(source):
    return client.messages.create(
        model="claude-opus-5-6",
        max_tokens=1024,
        messages=[{"role": "user", "content": [
            {"type": "document", "source": source,
             "title": "Document Title", "citations": {"enabled": True}},
            {"type": "text", "text": "Summarize this document."},
        ]}],
    )

print(summarize({"type": "url", "url": "https://assets.anthropic.com/m/1cd9d098ac3e6467/original/Claude-3-Model-Card-October-Addendum.pdf"}))
print(summarize({"type": "file", "file_id": file_id}))  # id returned by the upload
```

Everything outside `source` stays constant in this function. The call to `client.messages.create` names `claude-opus-5-6` with `max_tokens=1024`, and it follows the layout of the documented plain text and PDF requests: one user message, with the document placed ahead of the text block that asks the question. Whichever reference is used, `"citations": {"enabled": True}` sits on the `document` block itself, next to `source` and not inside it.